Admin-level plugin provisioning is what Anthropic's Claude Cowork deployment guide recommends for a rollout. The guide warns that when individuals adopt AI tools without oversight, the result is shadow AI: dozens of private workflows nobody can see, audit or improve. It lists three benefits of admin-provisioned plugins, which are consistency across teams, security controls from the first user, and a single place to push updates when a workflow is improved.